**Questions and Answers on the Denodo MCP Connector**

*What is it, and where is it listed?*
The Claude marketplace lists the Denodo MCP Connector as an extension. It uses MCP (Model Context Protocol) to connect Claude Desktop to a Denodo Virtual DataPort database, which the listing describes as "enabling AI-powered querying of Denodo Virtual DataPort databases."

*Can a user who already holds a token use it to authenticate?*
The connector has an OAuth bearer token mode in which the user pastes a static JWT, or JSON Web Token.

*Does a pasted token get refreshed?*
Refresh is optional in bearer token mode. When the option is used, refresh is automatic and happens via a refresh token grant.

*Which tools have fixed names?*
There are five: `get_database_schema`, `get_view_names`, `get_view_schema`, `run_vql_query` and `validate_vql_query`.

*Are there any other tools?*
The connector also provides tools named on this pattern:

```
<database_name>_query_<tagged_view_name>
```

The first placeholder stands for a database name and the second for a tagged view name. As an illustration with made-up names, a database called `sales` and a tagged view called `orders` would fill the pattern as `sales_query_orders`.

*Which tools mention VQL queries?*
Two of them do. `run_vql_query` and `validate_vql_query` are separate tools, so running a query and validating one each have their own entry in the connector's tool list.